While tracing why thinking blocks stopped verifying on the Claude API, a developer can rule out a whole category of suspects: additions and rewrites made by the API itself. That category includes its own injected text, thinking clearing, context editing and server-side compaction. The place to look is the request that left the client, because that is the input to preserved thinking's prefix check, which detects changes to the conversation before a replayed thinking block.